**Setting rate limits on blockchain endpoints through Claude**

Rate limits on a blockchain endpoint can be addressed from Claude at two levels. Method-level limits have tools for listing, creating, updating and deleting: `list-endpoint-method-rate-limits`, `create-endpoint-method-rate-limit`, `update-endpoint-method-rate-limit` and `delete-endpoint-method-rate-limit`. Alongside those four sits `update-endpoint-rate-limits`, whose name carries no method qualifier. The five tools are part of the QuickNode connector offered in the Claude marketplace.